**Q: Using Claude Opus 5.6 on the Claude API, and my thinking blocks are blank. Did Claude skip thinking?**

Blank-looking blocks are the default on that model. A Claude API reply comes in pieces called blocks, and thinking blocks contain Claude's thinking before the answer. With Claude Opus 5.6, those blocks look empty by default, but they still contain the full thinking in encrypted form.

So don't treat them as junk. Save them in your conversation history exactly as Claude sent them, along with the text blocks that hold the answer. When your app sends the thinking blocks back with the next message, Claude can build on that thinking.